**Will the Messages API summarize long chats by itself?**

*New to Claude here. My chatbot's history keeps growing. Does the Messages API shrink it automatically, or do I switch something on?*

You have to opt in. The feature is threshold compaction (beta), which summarizes older context when input tokens reach a threshold. Enable it by adding a `compact_20260112` edit to `context_management.edits` and sending the beta header. With the Python SDK:

```python
import anthropic

client = anthropic.Anthropic()
response = client.beta.messages.create(
    betas=["compact-2026-01-12"],
    model="claude-opus-5-6",
    max_tokens=16000,
    messages=[{"role": "user", "content": "Help me build a website"}],
    context_management={"edits": [{"type": "compact_20260112"}]},
)
```

With no trigger specified, compaction begins at 150,000 input tokens. Append the whole `response.content` to your history so that compaction blocks are included. Managed Agents differs on this point, since compaction there is always on.